# Glossary: messages, threads and placeholders

These entries define terms that appear in the events of Claude Managed Agents (beta).

**Compaction.** Condensing conversation history so that it fits the context window. `agent.thread_context_compacted` reports it.

**Message.** Input from the client travels as `user.message` and may hold text, image, or document content. The agent's response arrives as content blocks in `agent.message`.

**Outcome.** Something the agent works toward, defined by the client with `user.define_outcome`.

**Redacted block.** The content block `{"type": "redacted"}`, with no other fields, marking content that Anthropic model policy withheld. It occurs only in what the platform emits, and the API returns a 400 error for a user event that includes it. Python code that quotes agent content back should drop it first:

```python
quotable = [b for b in blocks if b["type"] != "redacted"]
```

Here `blocks` is a list of content blocks parsed from JSON.

**Thinking signal.** `agent.thinking`, which shows progress through extended thinking and carries none of the thinking content.

**Thread message.** Communication between threads in a multiagent session. The thread whose stream carries the event is the sender for `agent.thread_message_sent` and the recipient for `agent.thread_message_received`. On the primary thread, sent messages are the session agent's tasks or follow-ups, and received messages are other agents' reports or questions.

**Workflow run ID.** The `workflow_run_id` field on `session.thread_created` (`workflowRunId` in Java, `workflowRunID` in PHP, `WorkflowRunID` in C# and Go). A workflow run's thread has the run's ID there. Other threads have `null`, seen as `None` in Python, `nil` in Ruby, `Optional.empty()` in Java and `""` in Go.